**Q: Cache miss reason is `unavailable`. Did my Claude Messages API request fail?**

No, the request itself was processed normally. In `diagnostics.cache_miss_reason`, the field that explains why the prompt cache could not fully reuse an earlier request's prefix, the type `unavailable` means only that the API can't give a diagnosis.

One case it includes is a request whose `model`, `system` and `tools` match the previous request's but whose other prompt-affecting parameters differ, such as `thinking` or `tool_choice`. If you see `unavailable`, those parameters are worth comparing between the current request and the one named by `diagnostics.previous_message_id`. This reason doesn't include a `cache_missed_input_tokens` count.